**I set `client_secret_post` for the gateway token exchange on self-hosted Claude Managed Agents. Is that all, or am I missing something?**

Two more settings are needed. `inference.credentials.exchange.auth.type` sets how the server authenticates to the OAuth token endpoint, and the values for a client secret are `client_secret_basic` and `client_secret_post`. Either one requires `inference.credentials.exchange.auth.secret_file`, the path of a file that holds the client secret. Using `exchange.auth` at all also requires `inference.credentials.exchange.client_id`, the server's OAuth client ID.

```yaml
inference:
  credentials:
    exchange:
      client_id: my-cma-client
      auth:
        type: client_secret_post
        secret_file: /secrets/oauth-client-secret
```

The ID and path are examples. These settings apply only with `inference.credentials.supplier: oauth_exchange`, and an exchange also needs `token_url` and `grant_type`.